While reviewing a junior colleague's pull request for a travel booking app, Amara sees a configuration object handed to the support feature. She wants to check that it carries the right values before she approves the change.

The object is a `ZoomCCItem` in the Zoom Contact Center Android SDK. The lifecycle guide in the partner-built Zoom plugin, kept in Anthropic's knowledge-work-plugins repository, says to build it with these values:

- `sdkType`
- either `entryId` or `apiKey`
- `serverType`
- campaign fields, when they are needed

The second line is a choice between two identifiers. For a scheduled callback channel, the guide says to initialize with `apiKey`. Campaign fields are conditional, so Amara should expect them only where they are needed. Once built, the item is passed to `service.init(item)` on the service obtained from `ZoomCCInterface`.